**How Chat and Cowork unified counts usage per member**

The Chat and Cowork unified reporting line on Claude Team plans is filled member by member. A piece of usage lands on it if the member had access to the new unified Claude experience (the combined chat and Cowork experience) at the moment the usage happened. Because the test is applied to each person at the time of use, one organization's reports can show three lines for a single day: Chat, Cowork, and Chat and Cowork unified.